**Q: Writing error handling for linked billing. If a customer's Claude Console org can't pay, does the charge fall to us? Which status codes matter?**

The charge doesn't fall to you. In linked billing (beta), Anthropic refuses the request and doesn't bill your platform for it. Handle three codes:

- **402:** The customer has reached its spend limit, or Anthropic can't currently bill it, for example because it's out of credits or suspended. The customer has to act, so ask them to check their limits and billing in the Claude Console.
- **403:** Anthropic can't bill the customer for any other reason.
- **503:** You may get this when Anthropic can't confirm right now whether the customer can be billed. Retry with backoff, and don't show the customer an error.